# Questions about changed behavior in Claude Code 2.1.347

**I typed `/remote-control` followed by some text. What does Claude Code do with it?**
From version 2.1.347 of Anthropic's coding tool, `/remote-control <message>` turns Remote Control on and sends the message to Claude. Naming a session is the job of `/rename`, and `/remote-control off` turns Remote Control off.

**Why did `/code-review` look at one branch of my stack?**
With no target, the command now limits itself to the current branch of a Graphite or git-town stack. This form reviews all of it:

```
/code-review origin/main...HEAD plus uncommitted changes
```

**Where did the "Important" label go?**
It was removed from `/code-review` findings, because a finding with no label is important. Labels now mark findings about security or your `REVIEW.md`.

**My skill contains `ID$1`, and the text came through unchanged. Is that intended?**
Yes. In skills and commands, a `$N` placed after one or two capitals stays as written. Use `$ARGUMENTS[1]` instead.

**How long does Claude Code wait for a first response through my gateway?**
It waits 5 minutes, where earlier versions waited 5 to 6. The same limit holds for custom base URLs, Bedrock, Vertex and Foundry, and a higher `CLAUDE_STREAM_IDLE_TIMEOUT_MS` extends it.

**What follows a 400 error that has no explanation?**
Behind gateways and on Bedrock, Vertex and Foundry, there is one retry. After that, optional API features stay off until you run `/clear`.